Left-out caveats, old information passed off as current, and missing important context are three problems that the claude-agent-sdk-demos research agent looks for when it verifies a statement. Claude is prompted to ask whether the claim suffers from each of them. That check is the "Context Analysis" step of the `/fact-check` slash command, defined in `research-agent/.claude/commands/fact-check.md`.